In Aiko's Windows app for remote cooking classes, the video window has a different shape from the chef's camera feed. Students complain that the cutting board at the edge of the shot is cut off.

The setting she needs is the aspect argument of `subscribeWithView`, the Zoom Video SDK call that renders a user's video into a window. The Zoom plugin's Windows Video SDK page lists four options:

- `ZoomVideoSDKVideoAspect_Original` letterboxes or pillarboxes, with no cropping.
- `ZoomVideoSDKVideoAspect_FullFilled` fills the window and may crop edges.
- `ZoomVideoSDKVideoAspect_PanAndScan` smart-crops to fill the window.
- `ZoomVideoSDKVideoAspect_LetterBox` shows the full video with black bars.

Because Aiko must keep the whole frame visible, `Original` or `LetterBox` suits her:

```cpp
canvas->subscribeWithView(hwnd,
    ZoomVideoSDKVideoAspect_LetterBox,
    ZoomVideoSDKResolution_Auto);
```